# Worked Example: Reviewing a Change with `/code-review` in Claude Code

A developer has finished a change to an order-processing module and wants it checked before merging. Claude Code's bundled `/code-review` skill (alias `/review`) looks for correctness bugs.

**Step 1: review local work.** With no target given, the skill reviews the current diff. It accepts `low`, `medium`, `high`, `xhigh`, `max`, or `ultra`, and the developer picks `high`:

```
/code-review high
```

**Step 2: keep the findings.** The developer is working over SSH and wants the review text in a file. Running `/copy` copies the last assistant response to the clipboard. This response contains code blocks, so an interactive picker opens with individual blocks and the full response as choices, which also happens for blockquotes. Pressing `w` in the picker writes the selection to a file instead. Had one more response followed the review, `/copy 2` would have reached the second-to-last one.

**Step 3: apply fixes.** Adding `--fix` has Claude apply the findings:

```
/code-review high --fix
```

**Step 4: review the pull request.** The target can also be a PR number, a branch, or a path. With `--comment`, the findings are posted on the GitHub PR or GitLab merge request:

```
/code-review high --comment 1234
```

The skill also accepts `--include-nits`, `--include-pre-existing`, and `--max-findings`, whose value is a number, `all`, or `default`.

**Step 5: go deeper.** For a deep review that runs in the cloud, the developer passes `ultra`:

```
/code-review ultra
```